`tres-asset-balance-validation` is a skill in the TRES Finance plugin for Claude Code. It validates the wallet balances recorded in TRES Finance against DeBank and delivers a discrepancy report in two formats: an interactive HTML file and a PDF. Its scope is limited to EVM-compatible wallets, and the skill attributes that restriction to a limitation of DeBank.